**Get Bundle Target (Claude Tag API, beta)**

Get Bundle Target returns one Bundle Target, the attachment of a Claude Tag Bundle to a Slack channel or a Slack workspace.

```
GET /v1/organizations/claude_tag/bundles/{bundle_id}/targets/{target_id}
```

The endpoint returns 404 when `target_id` is the identifier of a Bundle Target that belongs to another Bundle. It also returns 404 when the Bundle Target was detached.